Once `ZoomMtg.join()` has succeeded, an app using Client View in the Zoom Meeting SDK for Web can ask about the attendees and about the current user. The attendee call takes an empty object and is spelled with a lowercase l in "list": `ZoomMtg.getAttendeeslist({})`. For the user, the value arrives at `res.result.currentUser` in the success callback passed to `ZoomMtg.getCurrentUser()`.